Claude Haiku 4.5 was removed by Anthropic from the model selector on October 29, 2026. The model selector is the control where a person picks which Claude model answers. The removal covered chat, Claude Cowork, and Claude Design on the Free, Pro, and Max plans, and it included Claude Desktop and Claude Mobile. Claude Code, Team and Enterprise plans, and Claude Platform (API) were not affected.